A team running Anthropic's On-Call Kit needs a place where lessons from past incidents accumulate. That record does not begin empty, because oncall-setup Phase 1 fills it from the team's incident history. It then grows without a permission step: rule 8 of the kit's CLAUDE.md directs Claude to add to it after each incident without asking. Trimming is left to people, at any time they choose. The record is "the living incident log", and its template is `templates/lessons.md` in the anthropics/oncall-kit repository on GitHub.